The update procedure for an IP allowlist in the Claude Admin API (beta) has three steps:

1. Read the current list with `GET /v1/organizations/ip_allowlist`.
2. Send the complete new list, together with the `ip_ranges_version` from that read, to `POST /v1/organizations/ip_allowlist`.
3. Wait for the change to apply, and watch applications for 403 responses.

One case is handled differently. When the range being replaced is in use, the separate steps for moving traffic to a new range apply instead of this sequence.